**No options under "How Claude participates", just "@-mention Claude in this channel to activate". Why?**

Claude Tag shows that line in place of the options in two cases, and it appears both on the Slack channel's Configure page and on the channel's page in Claude Tag admin settings.

The first case is that Claude hasn't joined the channel yet. The line stays until Claude has joined.

The second is a channel shared across workspaces that all belong to your Claude organization. Claude runs in such a channel with your organization's default settings only, so you see the same line there instead of the choices for when Claude replies. Check whether your channel is shared that way before assuming Claude simply hasn't joined.